Performance, cost and security were the criteria weighed before one AI meeting company replaced its large language model provider with Claude. That company was Otter, as Anthropic's Claude Platform case study recounts. The study also reports on timing: although switching platforms involved logistics to work through, the integration was completed and Otter's launch was not delayed by it.